Last month's "Alice's Slack digest" run is still stored if nobody has deleted it, and that is expected behavior in Claude Managed Agents (beta). The platform keeps what a session recorded until you remove it yourself. The reason is that sessions are stateful resources, and the stored record, called the transcript, stays in place until deletion. A product that does not want old transcripts around has to delete them as a deliberate step.